`retry-after` and `x-should-retry` are the two response headers that govern retries in the Compliance API. The first applies to 429 Too Many Requests and holds the number of seconds to wait before retrying. The second matters for server-side statuses: a client checks it before retrying a 500 Internal Server Error, and a value of `false` rules out retrying a 502, 503, 504 or 529, statuses that otherwise call for exponential backoff.